**Setting the boundaries, not the timing**

A coworking-space operator has carefully tuned two agents, one for billing questions and one for room bookings. Its developer wants the front-desk assistant to use those two only, without scripting exactly when each handoff happens.

Multiagent orchestration in Claude Managed Agents (beta) divides control along this line. You decide, in the `multiagent` block of the agent's definition, which approaches are available: subagents, dynamic workflows or an advisor model. You can also limit the agent to agents that you list. The agent then determines when to use what it has been given.

For the front desk, list the two agents in `subagents.predefined_agents` and turn off `subagents.inline_agents`, which otherwise lets the agent define unsaved helpers. Workflows have their own list and their own `inline_agents` setting. The `multiagent_20261001` type behind these defaults is unavailable on Amazon Bedrock.